**Configuring the Claude Office add-in to use Entra ID tokens for Foundry**

To have Claude for Microsoft 365 authenticate each user to Microsoft Foundry with their own Entra ID token, leave `azure_api_key` out of the manifest URL and supply these parameters:

```
azure_resource_name=<Foundry resource name>
entra_sso=1
graph_client_id=<application (client) ID of the Entra app>
entra_scope=https://cognitiveservices.azure.com/.default
gateway_auth_source=entra
```

Should an `azure_api_key` still reach the add-in, it is disregarded, since the administrator chose keyless sign-in. The parameter responsible for that is `gateway_auth_source=entra`.